Before carrying Claude's reply into the next turn of a conversation in Rust, check it: a reply that came back empty, was refused, or got cut off in a tool call stays out of the history. Any other reply goes onto the existing `MessageCreateParams`, followed by the user's new message. The beta Claude API Rust SDK does both with `add_message`, as in `params.add_message(message).add_message(MessageParam::user("..."))`.